Bad code can get into a project the one time a developer forgets to double-check what Claude Code produced. The usual checks, asking for a test run or reading through the diff, happen only when a person thinks to do them. Because that gap opens with every change, the first skill (a packaged, reusable procedure) worth building in Claude Code is a verification skill, which does the checking without being asked.